For reading Trello content, Claude has one tool per kind of object. Boards go with `trelloReadBoard`, cards with `trelloReadCard`, checklists with `trelloReadChecklist` and lists with `trelloReadList`. The Inbox has `trelloReadInbox` and the Planner has `trelloReadPlanner`, while members and workspaces have `trelloReadMember` and `trelloReadWorkspace`. Together these make up the eight read tools of the Trello connector for Claude.